**Q: I set drop mode explicitly on my Claude API test requests and still see `thinking_mismatch_allowed` in the response. Is that a softer kind of drop?**

No, it indicates that your setting never arrived. A request with the beta header `thinking-binding-controls-2026-08-01` and this configuration never receives `thinking_mismatch_allowed` entries in `input_transformations`:

```json
"thinking": {"type": "adaptive", "block_binding": {"prefix_mismatch_behavior": "drop_block"}}
```

That entry type describes a thinking block that failed the preserved-thinking prefix check yet passed through unchanged, which is possible on Claude Fable 5.1 when the field is unset. Seeing it after setting `prefix_mismatch_behavior` means the field was stripped en route. The `drop_block_probe.py` replay script, which always sets the field, handles it that way: it marks the turn as not evaluated and the run as inconclusive.